Two complaints reached Marcus, a used-car dealer, in one week. A customer got the same text twice, and another kept receiving follow-ups after she had already answered. Marcus wants the whole sequence inspected before a third complaint arrives.

The audit-automation skill in Workflow Builder for GoHighLevel, a Claude marketplace plugin, is described as doing this inspection. According to the listing, it checks a GoHighLevel workflow for mistakes such as no stop after a reply, double messages, texts at night, missing consent, gaps and dead ends, and it gives the fix for each one. Both of Marcus's complaints match named items on that list: double messages and no stop after a reply. He can ask for a check of that workflow. To apply a fix, the plugin has a separate skill, change-automation, which shows old and new versions before saving.